**Reading vaults beyond the first page**

When vaults span more than one page in the Claude API, each request builds on the one before it. The opening call to the beta List Vaults endpoint carries no pagination value and yields page one. Its response includes a token called `next_page`. Copying that token into the next call to `GET /v1/vaults` fetches the following page, and the query parameter that receives it is `page`.

```
GET /v1/vaults
GET /v1/vaults?page=page_MjAyNS0wNS0xNFQwMDowMDowMFo=
```